A developer at an online bank built a chat channel alert that fires whenever Anthropic drops a warning or reminder into the storage bucket. She wonders whether watching that folder catches everything, and whether she must re-read old files for edits.

These messages are Safety Notices, part of Enterprise Frontier Safeguards (beta) on Claude Platform. A Safety Notice is a message from Anthropic about one or more Safety Cases (requests to investigate a set of messages) or about the organization as a whole. On Amazon S3, a notice file lands in the Case bucket at `review-notices/<id>.json`.

Re-reading is unnecessary, since Anthropic never changes a notice file once written. The folder alone is incomplete, though: Anthropic doesn't write every Safety Notice as a file. The Safety Cases API lists all of them, so a complete alert polls that API.